Loss of control over the processing chain is the risk when a Data Processing Agreement grants blanket authorization for sub-processors with no notification, and the standard response is to require notice plus a right to object. A sound agreement also demands written authorization (general or specific), gives notice of changes and a chance to object under general authorization, binds sub-processors in writing to the same obligations, and keeps the processor liable for how they perform. These positions belong to the DPA checklist in the compliance-check skill of Anthropic's legal plugin, which assists legal workflows without offering legal advice.